An online furniture shop builds a returns assistant. One background tool gathers a customer's messages and courier notes, and another tool issues the refund. The developer tested with canned output and now wants to connect real data and real money.

Two cautions apply when a loop for async tools on the Claude Messages API moves beyond stand-ins. In Anthropic's tutorial the slow tool returns a fixed summary, but real output, such as a test log, can carry text from outside the developer's control. Customer messages and courier notes are text of that kind, so the output should be treated as untrusted.

The refund is the second concern. A tool that takes a risky step, such as a deploy or a payment, needs the async tool output handled safely. Anthropic's async tools guidance covers the two cases under "Treat tool output as untrusted" and "Handle async tool output safely".